**API surface of Translations A and B**

Translation A, the rulebook-guided TypeScript port of toml 0.10.2's `encoder.py` in the run1-toml run of Anthropic's code-migration-kit-with-claude-code, preserved every name and class. That included the `_dict: DictFactory` parameter, `TomlPreserveInlineDictEncoder`, and both `TomlNumpyEncoder` and `TomlPathlibEncoder` as documented shims. Translation B, the scratch baseline, reshaped the surface. It dropped the `_dict` parameter, dropped the numpy and pathlib encoders, renamed `TomlPreserveInlineDictEncoder` to `TomlPreserveInlineTableEncoder`, and had constructors take options objects. Row 14 of the difference report lists these differences.